Priyanka runs IT for a small design agency. Before onboarding a new client team, she wants to see how her company's Claude platform account is already divided up, and then add one more area for the newcomers.

The beta organization API on the Claude platform handles both jobs with a single path. The resource is the Workspace, and the HTTP method decides what happens:

```
GET  /v1/organizations/workspaces
POST /v1/organizations/workspaces
```

A `GET` to `/v1/organizations/workspaces` is the List Workspaces operation, so Priyanka sends it first to see what exists. A `POST` to that same path is Create Workspace, which she sends once she has confirmed that nothing suitable is there yet. Neither path contains a `workspace_id`, because both operations address the collection of Workspaces and not one particular Workspace.